**Q: How do I find out which events an MCP server offers, and what does the reply look like?**

Call `events/list` on a server that has advertised the Events extension. In SEP-3415 (created 2026-10-05, for protocol revision `2026-07-28` and later), the request takes an optional `cursor` param for pagination. The result carries `resultType: "complete"` and an `events` array:

```jsonc
{
  "resultType": "complete",
  "events": [
    {
      "name": "incident.created",
      "description": "Fires when a new PagerDuty incident is created",
      "delivery": ["webhook", "push", "poll"],
      "inputSchema": { "...": "..." },
      "payloadSchema": { "...": "..." },
      "_meta": { "...": "..." } // optional
    }
  ],
  "nextCursor": "..."
}
```

The `delivery` field lists supported delivery modes, `inputSchema` describes subscription arguments, and `payloadSchema` is the JSON Schema for `data` in delivered events. The `nextCursor` field is present when more pages are available, with the same semantics as in `tools/list`.